**Neither ZDR nor HIPAA: which conversation feature?**

Claude Platform reports a feature's data handling under two headings, zero data retention (ZDR) and HIPAA. A feature that reads "Not eligible" under both is the one that stores a conversation on the server briefly so that later requests send only new messages. Its name is message threads, and it is in beta on the Messages API. Threads are separate from session threads in Claude Managed Agents, so the double "Not eligible" rating described here refers to `/v1/messages` requests that include `thread`.